**Inheritance and removed channels in Claude Tag**

Whether Claude is on in a Slack channel can come from two places in Claude Tag: the channel's own settings, or a value that the channel inherits, for example from its Slack workspace. Removing a channel through the Claude Tag API (a beta, for Claude Enterprise organizations only) deletes the first and doesn't touch the second. The inherited value therefore decides what happens afterward.

When that value is off, Claude remains off in the channel. When it is on, Claude replies to its next mention, even if the channel's own setting had been off before removal. That mention sets the channel up again. The new setup has a different ID, carries no settings of its own, and holds none of the memory that removal deleted.

An administrator can look ahead before deleting. Calling List Slack Workspaces with `include_inherited` set to `true` and finding the channel's workspace reveals its `enabled` setting. The SDKs spell these names differently: Java and PHP use `includeInherited`, while C# and Go use `IncludeInherited` and `Enabled`. If the workspace shows `true`, removal would switch Claude back on, so a channel where Claude must stay off should be kept.

Channels shared across an Enterprise Grid need separate treatment. For them the workspace check isn't enough to establish that Claude will stay off, and the channel's memory and other data can remain after removal. If Claude must stay off in such a channel, the administrator keeps the channel and limits Claude in it, as the Claude Tag admin guidance on channels shared across workspaces describes.